**Q: I've charted plenty of utility claims. For a number like `D712,345`, I'd just break the figure into elements and chart it the same way, correct?**

No. A `D` prefix marks a design patent under 35 U.S.C. §171, which has a different test, a different claim structure and different damages. The infringement-triage skill in the ip-legal plugin of Anthropic's claude-for-legal repository explains that a design patent has a single claim defined by the drawings, so charting a figure as if it were a utility claim's element list is wrong doctrine. For `D`-prefix patents the skill tells Claude not to build a claim chart, not to run doctrine of equivalents, and not to do element-by-element mapping. The ordinary-observer test applies instead.